**Incident review: the prompt edit that vanished**

*Summary.* Two support leads edited the same Claude Managed Agents agent through an internal admin tool within a minute of each other. Dana rewrote the system prompt to cover refunds, and Marco rewrote it to cover shipping delays. Both saves succeeded, but only Marco's text ended up in the latest version.

*Cause.* The tool called `POST /v1/agents/{id}` without the optional `version` field. An update sent that way is unconditional: the most recent one silently replaces any concurrent one, and neither caller gets an error. That mode is meant for a process that owns the agent, such as a CI script pushing checked-in definitions. A tool shared by several people does not own it.

*Fix.* The tool now loads the agent with `GET /v1/agents/{id}`, keeps `.version` from the response, and sends it back on save:

```
POST /v1/agents/agent_abc123
{"version": 7, "system": "You are a support agent. Handle refunds first."}
```

Supplying `version`, which must be at least 1, enables optimistic concurrency, the recommended default for interactive callers. If someone else has already moved the agent to version 8, the request fails with a 409. The tool then re-reads the agent, shows the newer prompt, and lets the editor retry. After a successful save, the tool stores the `version` from the update response beside the agent ID for the next edit.

*Finding during testing.* A tester saved text identical to what was already stored, but from a browser tab still holding version 7 after the agent had reached 8. The request returned a 409. This is expected: a stale `version` is rejected even when every submitted field matches the stored value. The tool handles that case with the same re-read and retry as any other conflict.